**Why Claude called a tool that was never listed**

Suppose a Python agent on the Claude Agent SDK sets `allowed_tools=["Read", "Grep"]` and has no deny rules, yet Claude requests `Edit`. That request is expected behavior. Leaving a tool out of both rule lists doesn't take it away from Claude, so every session tool omitted from the two lists can still be requested. If approval is needed, the active permission mode takes over the call. The two lists in question are `allowed_tools` and `disallowed_tools` in Python, or `allowedTools` and `disallowedTools` in TypeScript.